**A pre-adoption checklist for Claude API fast mode**

Fast mode, set with the `speed` request field, runs the same model faster for more money. Five points should be read from its current documentation before adoption:

1. What it speeds up.
2. How it is rate-limited.
3. Whether fast and standard speed share cached prefixes.
4. What the price multiplier applies to.
5. What it can't be combined with.

The third point shapes error handling. If the two speeds do not share cached prefixes, a request that falls back to standard speed after a 429 (rate-limit) response also meets a cold cache, so plan for 429s.